Telling Invoice Clarification apart from Refund Requests is a narrower job than choosing among every intent a support desk handles. A prompt written only for billing tickets can concentrate on that context, while hardware and network questions get a prompt of their own. Greater nuance and accuracy can follow from this split, although running multiple classifiers can make routing slower. The arrangement that allows a separate prompt for each parent path is hierarchical classification with Claude.